**How many tools does Adspirer Search Ads ship with, and which ones are for getting set up or checking status?**

The Claude marketplace listing for Adspirer Search Ads shows 15 tools in total. Five of them are setup and status tools: `start_here`, `activate_ad_accounts`, `get_connections_status`, `get_tool_schema` and `get_usage_status`. The other ten are the read and write pairs for Google Ads and Bing Ads (`google_ads_read`, `google_ads_write`, `bing_ads_read`, `bing_ads_write`), the tools `google_analytics`, `google_search_console` and `google_tag_manager`, and the task tools `competitor_ads_research`, `audit_conversion_tracking` and `get_campaign_performance`.